**`status` on a compliance review case**

`status` tells whether Anthropic is still waiting for a response to a compliance review case, a case about flagged messages. In responses from the Claude API's beta List Review Cases endpoint (`GET /v1/compliance/review/cases`), the field is an object and not a plain string. Its `type` is `"open"` or `"closed"`, and a closed status also carries a `reason`. An open case looks like this:

```json
"status": {
  "type": "open"
}
```